**Q: There's a short Operations page in the morning pulse output. That's the condensed version that takes over from the dashboard, right?**

It doesn't take over. In Claude for Manufacturing's morning-plant-pulse skill, the short page is separate from the Operations Command Center dashboard and never replaces it. It is rendered after the publish so that it can link to the dashboard:

```
python3 -I <this skill's folder>/scripts/render_short.py --out pulse-output [--full-page-url <url>]
```

The script writes `operations-short-<site>-<day>.html` beside the run's figures and checks its own result. If that check fails, the script writes nothing, and Claude's reply has to say that the short page was not written.